**Q: My intake just says "three lots delivered." What will /demand-draft do with that?**

If the intake doesn't confirm the delivery structure, the skill in Anthropic's claude-for-legal repository tells Claude to flag the question and not silently assert that U.C.C. § 2-612 (installment contracts) applies:

```
[VERIFY: is this an installment contract under § 2-612, or a single-delivery contract split into lots by shipping convenience?]
```

For a multi-lot goods breach letter, the skill cites § 2-612 as the primary framework, and cites § 2-711 and § 2-712 (cover) as remedies while stating the breach standard in § 2-612 terms. It also places a `[SIGNER NOTE:]` block above the draft. That note says § 2-612 and § 2-601 (perfect tender) have materially different breach standards and asks the signer to confirm before sending that the delivery structure supports installment-contract characterization.